`betas` is an optional argument of the `anthropic_beta_skills` data source in the Anthropic Terraform provider (public beta). It takes a list of strings, and each string is a value to send in the `anthropic-beta` header. These values are added to the `betas` configured on the provider itself; they do not replace them. In the example, the list comes from a Terraform variable.

```hcl
variable "extra_betas" {
  type = list(string)
}

data "anthropic_beta_skills" "example" {
  betas = var.extra_betas
}
```